# Threat model entry: supplier notes read by a purchasing agent on the Claude API

**System.** A purchasing agent has a client tool, `fetch_supplier_note`, that the application runs to pull text from a third-party API. Claude requests it with a `tool_use` block and receives the output in a `tool_result` block.

**Threat.** Suppliers write the notes. Whoever controls that text could embed instructions intended to redirect Claude, which is known as indirect prompt injection. Webpages, inbound email and user uploads carry the same risk.

**Control 1: placement.** The note is handled as untrusted and stays inside the `tool_result` block. It is not copied into the `system` prompt or into a plain user `text` block.

**Control 2: format.** `content` accepts a string or a list of `text`, `image`, `document` or `search_result` blocks, so the note fits without leaving the result. (Computer use and browser use member results are narrower: `text` and `image` only, with one optional `browser_state` block for browser use.) This agent sends the note as a plain-text document:

```json
{
  "role": "user",
  "content": [
    {
      "type": "tool_result",
      "tool_use_id": "toolu_01",
      "content": [
        { "type": "text", "text": "Supplier note follows" },
        {
          "type": "document",
          "source": {
            "type": "text",
            "media_type": "text/plain",
            "data": "Pallets ship on Tuesdays."
          }
        }
      ]
    },
    { "type": "text", "text": "Summarize the shipping terms." }
  ]
}
```

**Control 3: the application's own text.** The final block above is written by the application and quotes nothing from the supplier. It follows the result because the API requires all `tool_result` blocks to open the content array; text placed ahead of them gets a 400 error. A trailing text block is correct here because the assistant turn called only client tools. If a server tool call were still awaiting its result block, the message would have to omit that text.